**Category keywords: CRM, wiki, data warehouse and conversation intelligence**

The cowork-plugin-customizer skill, found in Anthropic's anthropics/knowledge-work-plugins repository, assigns keywords to tool categories for use with `search_mcp_registry`, which searches the MCP directory for available connectors. The last four rows of its mapping are:

- `crm`: `["salesforce", "hubspot", "crm"]`
- `wiki-knowledge-base`: `["notion", "confluence", "outline", "wiki"]`
- `data-warehouse`: `["bigquery", "snowflake", "redshift"]`
- `conversation-intelligence`: `["gong", "chorus", "call recording"]`